For a multi-site trial, a database programmer needs the protocol to say where phone numbers live, what travels to the central analysis group, and what happens afterward. The example confidentiality text in the FDA protocol template of Anthropic's clinical-trial-protocol skill (anthropics/healthcare repository) offers wording that must be customized.

Participants' contact information is stored securely at each clinical site for internal use during the study. Research data go to a Data Coordinating Center, whose name the author fills in, without contact or identifying information. Each participant and their data are identified instead by a unique study identification number. The data entry and study management systems are secured and password protected.

At the end of the study, all databases are de-identified and archived at the Data Coordinating Center. Records stay in a secure location for as long as the reviewing Institutional Review Board (IRB), institutional policies or sponsor requirements dictate.